Late one evening a developer at a language-tutoring startup is chasing a problem in the bot that listens to Zoom lessons. He wants more detail in its output, and in a structured form rather than running text. The bot uses the Zoom RTMS SDK, which receives meeting media, and its logging is set through three environment variables, as listed in the RTMS SDK quickstart of the partner-built Zoom plugin (anthropics/knowledge-work-plugins). `ZM_RTMS_LOG_LEVEL` accepts error, warn, info, debug or trace. `ZM_RTMS_LOG_FORMAT` accepts progressive or json. `ZM_RTMS_LOG_ENABLED` controls whether logging is on. The quickstart shows info, progressive and true; for his investigation he changes the first two:

```bash
ZM_RTMS_LOG_LEVEL=debug
ZM_RTMS_LOG_FORMAT=json
ZM_RTMS_LOG_ENABLED=true
```